The error text ``was found without a corresponding `web_search_tool_result` block`` comes from the Claude Messages API as a 400 `invalid_request_error`. It appears when the follow-up to a mixed `tool_use` response places text or other content after the `tool_result` blocks, which ends Claude's turn while web search is still waiting. Other server tools put their own names in the message. With programmatic tool calling, where code in `code_execution` calls your tools, the same mistake reads `only tool_result blocks are allowed`.